**Self-test: spot the problem in each connector sign-up plan**

Each plan below concerns sign-up from a Claude connector, which is built on signing in with Claude (beta). Find the flaw before reading the answer.

**1. "I'll test with my own Claude account. It already has an account on our test server."**
The test needs a Claude account whose email address has no account there and that appears on the test app's **Test users** list. Deploy to the test server first, and use a browser that's logged out of your product.

**2. "I connected our test server as a custom connector, so I'm waiting for `idp_hint=claude` to show up."**
You add it yourself: append `&idp_hint=claude` to the authorization endpoint's URL and reload. When the endpoint redirects immediately, the browser's network panel has the URL.

**3. "The test passed, so the Continue with Claude dialog box is live for our listing."**
It stays off until you test with your listing and ask Anthropic to enable it.

**4. "We ignore existing sessions. If Ana's account was logged in and Ben signs in with Claude, we save his `sub` on Ana's account."**
The `sub` from the ID token must not be stored on the account that the browser was already logged in to. Choose the account to use, log the person in to it, and name it on your permission screen.

**5. "People who sign in on our site with Claude get the connector automatically."**
They don't. Put a **Connect to Claude** button on the page after sign-in.

**6. "That button can point at our homepage."**
Its target is your listing URL, `https://claude.ai/directory/connectors/SLUG`, with your listing's slug in place of `SLUG`.